Capitalization of the password parameter differs between the two views of the Zoom Meeting SDK for Web. Client View, which joins through `ZoomMtg.join`, expects `passWord`. Component View, which joins through `client.join`, expects all-lowercase `password`. According to the error-code reference in the Zoom plugin, a Claude plugin for planning, building and debugging Zoom integrations, this parameter is the thing to verify when a join fails because of an incorrect password, which the SDK reports as `3004` WRONG_MEETING_PASSWORD.